An environment worker is the SDK component that runs tools when a Managed Agents agent uses a self-hosted sandbox. In the Anthropic SDKs for Python, TypeScript, and Go, the worker emits an OpenTelemetry span for each tool it runs and each request it sends, grouped under one `anthropic.environment.work` span per work item. To receive the spans, set up SDK tracing in the process that runs the worker, and let the sandbox reach your observability platform or OpenTelemetry Collector over the network.